A platform engineer is handed an outage with a vague title. He wants to see exactly what the monitoring tool sent, and he suspects that one of the signals belongs to a different problem.

PagerDuty calls those signals alerts: the raw trigger events grouped under an incident. The `pagerduty-api` skill in Anthropic's `claude-tag-plugins` repository documents how to list them:

```
GET /incidents/{id}/alerts?statuses[]=triggered
```

`statuses[]` accepts `triggered` or `resolved`, and the call also takes `alert_key` and `sort_by`. Each alert's `body.details` / `body.cef_details` carry the originating monitoring system's payload, which is the original data he is after.

For the misplaced signal, `/incidents/{id}/alerts/{alert_id}` addresses one alert. GET reads it, and PUT either resolves it or re-associates it with a different incident.